Shipping an SDK bump on its own, with the fixes planned for later, is the wrong sequence for a Claude API version upgrade from `2023-06-01`. First work through the breaking changes and update the code for every one that applies. Also make the edits that the new SDK or CLI version needs, then run the integration's tests against the new API version. Once that is done, a single release carries both the fixes and the move to `2026-10-21`.